**Create Session with `initial_events` and an S3 resource (Amazon Bedrock)**

Create Session (POST `/anthropic/v1/sessions`) in the beta Claude Managed Agents API for Amazon Bedrock can carry `initial_events`, the events sent to the session right after it is created. When the session has an `s3_mount` or `s3_object` resource, such a request tries to start the session's sandbox but does not wait for it. Should the sandbox fail to start, the session is created anyway.